An observability engineer, Callum, already runs a monitoring stack for his company's services and wants data from Claude Desktop to land there as well. After a storage mishap on his side, he also wonders whether Anthropic would have a backup to send him.

Claude Desktop supports an OpenTelemetry export, which sends data to a collector, the receiving service that the organization configures. In a deployment managed with the Enterprise Admin Console, Callum sets the collector on the **Telemetry & updates** page, and it must use an `https://` endpoint.

The export goes to his collector only. Anthropic doesn't store it, so there is no Anthropic copy to recover from. This export is separate from the essential telemetry (crash and error reports) and non-essential telemetry (product analytics) that Anthropic does store unless they are turned off on the same page.